**My `legacy/` entry is a symlink to the real repository elsewhere on disk. Is a deny rule on `legacy/` enough for the code-modernization plugin's protection check?**

Not by itself. According to the `modernize-preflight` command, when `legacy/$system` (the path where the plugin expects your code) is a symlink, the `Edit` deny rule must also cover the link's real target. A `legacy/` rule matches the link's path, not the path of its target. Add a rule of this form to `permissions.deny`, using the target's actual location:

```
Edit(//real/path/**)
```

Check 7, the edit-protection check, reports ✅ only when deny rules exist for both the link and its target.